A marketing coordinator uploaded her company's brand rules to Claude and labeled the package "helps with content." When she asks for a slide deck, Claude ignores the rules and produces something generic.

The label is a likely cause. Her package is a custom skill, and its description tells Claude when to invoke it. Anthropic's advice is to write a clear, specific description. "Helps with content" names no occasion for use. A version such as "Apply our brand colors, fonts, and voice when creating presentations or marketing documents" states when the skill applies.

If Claude still skips the skill after the rewrite, she can verify that it is toggled on in her skills list and that its instructions are clear and well-structured. She can also name it directly in the request, for example: "Use my brand guidelines skill to create a presentation."